`MODE_ENTER`, the activation reminder in Anthropic's Python orchestration mode example for the Claude API, sets a goal and a sizing rule. The goal is the most exhaustive, correct answer, ahead of the fastest one. The rule ties each parallel subagent workflow to the problem's natural decomposition, not the Workflow tool's maximum. It is a mid-conversation system message, needing model and platform support.

```python
MODE_ENTER = (
    "Orchestration mode is on: optimize for the most exhaustive, correct answer rather than "
    "the fastest one. Use the Workflow tool on every substantive task, sized to the problem's "
    "natural decomposition rather than the maximum the tool allows. See the Workflow tool's "
    "description for standing consent, granularity guidance, and quality patterns. Work solo "
    "only on conversational or trivial turns."
)
```